An analyst tracking upcoming company and macro events ends up with two standard deliverables and one optional extra. The calendar arrives as an Excel workbook whose columns can be sorted. The weekly preview arrives as a markdown email or note. Google Calendar integration is the optional piece. These are the outputs set out by the `catalyst-calendar` skill, which Anthropic publishes in the GitHub repository anthropics/financial-services.